A batch rate of $5 per million input tokens and $25 per million output tokens applies to four models on the Claude API's Message Batches API: Claude Fable 5, Claude Mythos 5, Claude Fable 5.1 and Claude Mythos 5.1. The lower pair, $4 per million input tokens and $20 per million output tokens, belongs to the 5.2 versions, namely Claude Fable 5.2 and Claude Mythos 5.2. Access to these Mythos models is limited to verified organizations.